The account that runs Claude Code's self-hosted Agent Proxy needs read access to every file that the proxy reads. Those are the files named by its settings, such as `SELF_HOSTED_AGENT_PROXY_KEY_FILE` and `SELF_HOSTED_AGENT_PROXY_CA_FILE`, and the files at the `file:` paths inside the secrets file, which is optional. The Agent Proxy key calls for tighter permissions: store it in a file that only the proxy's account can read.